# Briefing: Generating Video From Claude Code With the QuickDesign Plugin

**What it is.** QuickDesign (quickdesign.io) ships a command-line tool on npm, `@quickdesign/cli`, that its README says lets anyone, a Claude Code agent included, operate the full QuickDesign stack from a terminal.

**Where it is documented.** The README appears under `quickdesign` in anthropics/claude-plugins-community, Anthropic's mirror of the community plugin marketplace. A warning on that repository says it is deprecated, points users to claude.ai/plugins, and notes that plugins installed from that marketplace may stop loading.

**How the plugin is added.** The README's plugin route takes two commands inside Claude Code:

```text
/plugin marketplace add ottasilver/quickdesign-cli
/plugin install quickdesign@quickdesign
```

**The catch.** The plugin carries the Claude Code skill but no binary. Actual generation needs `quickdesign` on PATH, so `npm install -g @quickdesign/cli` remains necessary.

**What it can generate.** For video, the choices are Sora 2, Kling and Seedance 2.0, including reference-to-video and UGC. For images, they are Nano Banana and GPT Image. Starting the job, polling it and saving the file all happen in a single command.

**A sample job.** Reference-to-video builds a clip from supplied images. In this Seedance 2.0 example, `--reference-image` is given twice, a bracelet first and a model second, and the prompt refers to them as `@Image1` and `@Image2`:

```bash
quickdesign video generate --provider seedance \
  --reference-image https://cdn.example.com/bracelet.jpg \
  --reference-image https://cdn.example.com/model.jpg \
  --prompt "@Image2 wearing @Image1, slow catwalk" \
  --aspect-ratio 9:16 --duration 5 --wait -o ./catwalk.mp4
```

Still images follow the same pattern through `quickdesign image generate`, with `--prompt`, a model such as `--model nano-banana-2`, and `--wait -o` followed by a file name.